One request per second is the sustained pace for modifying resources through the Claude Tag API (beta, limited to Claude Enterprise organizations) once the initial burst of 60 is spent. A migration script that writes faster than that, whether with `POST` or with `DELETE`, starts getting `429 Too Many Requests`. The script has run into the change budget, the per-organization rate limit shared by those two HTTP methods.